Claude Managed Agents supports three kinds of tools, and the difference between them is who runs each one. Prebuilt Claude Agent tools, declared as `agent_toolset_20260401`, cover file operations, bash and web access. MCP tools, declared as `mcp_toolset`, expose what connected MCP servers offer and are run by Anthropic's orchestration layer. Custom tools are the third kind: the developer's own application handles each call and returns the result.